Twelve small bugs have sat in Marcus's issue tracker for months. He maintains an open-source charting library on GitHub, and his routine is to fix one each Sunday, which never catches up with new reports.

Background work on a bug backlog is a good use for Claude Code cloud sessions, which are Claude Code sessions that run on cloud infrastructure against GitHub repositories. Marcus can assign Claude several issues and let them run in parallel. He starts a task for each bug from Claude Desktop, claude.ai/code, Claude Mobile, or his terminal with `claude --cloud`. Every task runs in its own isolated environment and proceeds independently, so he doesn't have to monitor them one by one. More than one task can work on the same repository at the same time, and each ends in its own pull request for him to review.